**A client and a server each waiting on the other**

One turn in a Claude Managed Agents session produces two custom tool calls. Your client approves the second and then blocks until the approval is reflected on the stream, leaving the first unanswered. The server may be holding that reflection until the first call has its answer, so neither side moves. Avoid this by answering the turn's earlier calls independently of the wait. What the client is waiting for is the echo of its `allow`, which can depend on those earlier answers.